**List organization users**

List organization users, `GET /v1/compliance/organizations/{org_uuid}/users`, is the Claude Compliance API endpoint that returns a paginated list of one organization's users, sorted by organization join date ascending. It takes `limit` and `page` query parameters.

```bash
curl --fail-with-body -sS -G \
  "https://api.anthropic.com/v1/compliance/organizations/91012d09-e48b-438e-a489-1bebfd8fa6f9/users" \
  -H "x-api-key: $ANTHROPIC_COMPLIANCE_ACCESS_KEY" \
  -H "anthropic-version: 2026-10-21" \
  --data-urlencode "limit=500"
```

Every record contains `id`, `full_name`, `email`, `organization_role`, and `created_at`.